Seat-based Enterprise subscribers were given the same default model as other premium plans when version 2.1.251 of Claude Code was released. The changelog entry for that version describes the move as "matching other premium plans". The model that those subscriptions began defaulting to in that release was Opus 5.